**After we turn on domain capture, can a new hire still sign up for a personal Claude account with their company email?**

No. Domain capture is the Claude Enterprise organization-level setting, labeled **Migrate accounts using your domain**, that enforces a rule that no non-Enterprise accounts can exist on your verified domain. Once it is enabled, any new account created on that domain goes directly through single sign-on (SSO) and into your Enterprise workspace. No personal account is created along the way.

For example, a new employee who creates a Claude account with a work address on the captured domain is routed through your SSO instead of ending up with a separate Free account. Domain capture can't be reversed after you enable it.